`stop_reason.type: requires_action` marks an idle Claude Managed Agents session (beta) that is waiting on the user, for example because a tool call is paused for approval. The shell session loop in Anthropic's `ant` CLI does not treat this case separately: it ends at `session.status_terminated` or at the first `session.status_idle`, including one with this stop reason. The paused call can be answered by attaching a terminal to the session:

```sh
ant beta:sessions connect "$SID"
```